**I run learning for our company on DataCamp. My understanding is that the Claude plugin can handle admin work and reporting too, but only after I authenticate. Have I got that right?**

You have. The DataCamp plugin's listing in the Claude marketplace says that authenticating is what unlocks team admin. Once authenticated, you can manage groups, members and assignments through the assistant. You can also run live reporting on progress, engagement and adoption, which the listing describes as a way "to track how learning is landing across your organization." Searching the DataCamp catalog and looking up courses or exercises is separate and needs no sign-in.